**Q: Claude Security scans in Claude Code don't eat into my usage, do they?**

They do. Anthropic's Jul 22, 2026 announcement of the Claude Security beta plugin says plainly: "Each scan counts toward your usage." The plugin offers two kinds of vulnerability check in Claude Code, one across a whole codebase and one covering only your changes before a commit, and the statement covers each scan with no exception made for either kind. Running `/claude-security` several times means several scans, and every one of them is counted.